`${CLAUDE_PLUGIN_ROOT}` is an environment variable available to Claude Code plugin commands, meaning slash commands bundled with a plugin. It resolves to the absolute path of the plugin. According to the command-development skill in the plugin-dev plugin, it serves four purposes: referencing plugin files portably, executing plugin scripts, loading plugin configuration, and accessing plugin templates.

```markdown
@${CLAUDE_PLUGIN_ROOT}/config/settings.json
```